The Tella connector for Claude offers a feature that its marketplace listing calls "Edit by transcript." Tella is a tool for recording and sharing videos, and this feature lets a user point to a part of a video by what is said in it. According to the listing, the user can say something like "cut the part where I talk about pricing," and Claude finds that section and removes it.